**How to connect a private MCP server to claude.ai with a Claude Enterprise MCP tunnel**

An MCP tunnel carries Claude's requests to a Model Context Protocol (MCP) server in your private network. The work is split between an Owner (a member with the Owner or Primary Owner role) and your infrastructure team.

1. Ask your Anthropic account team for access to MCP tunnels, since no other route to access exists. Copy your organization ID from **Organization settings > Organization and access** into the request. When access arrives, Owners see **Tunnels** in **Organization settings**.
2. Have an Owner open **Organization settings > Tunnels** and create the tunnel together with its tokens.
3. Hand the tokens to the infrastructure team. They use them to run the tunnel stack in your network, which is a few containers from images that Anthropic publishes.
4. Pick the deployment method that matches your environment: Helm for Kubernetes, or Docker Compose for a Linux host. One deployment in a cluster or on a host is called an install, and it typically holds `tunnel-client` (the tunnel client), `mcp-proxy` (the proxy) and `setup` (the setup component).
5. Give the stack a named route for each MCP server, pointing at the server's internal HTTP or HTTPS URL. The name becomes a subdomain of the tunnel domain.
6. Have the Owner add the connector under **Organization settings > Connectors**.

The connector URL joins the route name, the tunnel domain and the server's path. For the tunnel domain `abc123.tunnel.anthropic.com`, a route called `docs` and the path `/mcp`, it is:

```
https://docs.abc123.tunnel.anthropic.com/mcp
```